Small business owners and the accountants who work for them were the audience for a joint release by Anthropic and Intuit dated December 8, 2026. The release consisted of a pair of Claude plugins developed through that partnership. One is named QuickBooks in Claude; the other is named Intuit Accountant Suite.